A dentist who manages his own investments worries about how his portfolio would hold up in a downturn. He would also like to weigh ways of offsetting that risk, and he asks whether a Claude plugin covers this kind of thinking.

The Clear Street listing in the Claude marketplace names these uses directly. It says Clear Street MCP, its name for the plugin's access to Clear Street account information, market data and finance news, can be used to "research opportunities, analyze portfolio performance, assess risk scenarios and evaluate sophisticated trading opportunities and hedging strategies." Assessing risk scenarios fits his downturn question, and evaluating hedging strategies fits his wish to offset losses. Portfolio analysis and research are the other uses Clear Street's listing claims. He can add the plugin at claude.com/marketplace/plugins/clearstreet.